`user.tool_confirmation` approves or denies a pending tool execution in a Claude Managed Agents session (beta, Claude API). Its `result` is either `"allow"` or `"deny"`. Its `tool_use_id`, 1 to 128 characters long, holds the id of the event being answered: an `agent.tool_use`, `agent.mcp_tool_use` or `agent.custom_tool_use` event whose `evaluated_permission` is `ask`. The confirmation is sent through `POST /v1/sessions/{session_id}/events`.

```json
{
  "events": [
    {
      "type": "user.tool_confirmation",
      "tool_use_id": "<id of the agent.tool_use event>",
      "result": "allow"
    }
  ]
}
```